An office administrator who handles scanned documents notices that the code for turning pages upright gets written from scratch every time the job comes up. A colleague is building a skill, a self-contained package of instructions and resources, for their Claude Code plugin and asks where such code belongs.

The skill-development skill in Anthropic's plugin-dev toolkit places it in the skill's `scripts/` directory, which holds executable code in Python, Bash or similar languages. It gives two conditions for including a script: the same code is being rewritten repeatedly, or deterministic reliability is needed. Its illustrative example matches this case, `scripts/rotate_pdf.py` for PDF rotation tasks. The administrator's job meets the first condition, so the colleague would save the rotation code once under `scripts/` inside the skill's directory.